Sparing users the Connect press for remote MCP connectors became possible in third-party (3P) deployments of Claude Desktop on 2026-12-29, in v20.10192.0. For entries in `managedMcpServers`, sign-in through an identity provider like Okta used `oauth.enterpriseManaged`, while sign-in by the user's Windows login used `oauth.autoConnect`. An incomplete entry had a clear consequence: when a setting required by these methods was missing, Claude Desktop did not load that connector.